Being locked out of a paid Claude account, say after losing the sign-up mailbox, blocks the usual refund steps, because they begin with logging in. The way around it is to write from a different email address, cc the address that belongs to the locked account, and then reply asking to cancel the paid plan and get a refund. These messages go to Claude's Support team.